`src_language` and `enable_lid` are the two settings that control language in Zoom RTMS transcription, which supports 36 languages. `src_language` sets a fixed requested language. `enable_lid` toggles Language Identification and is enabled by default. The Zoom plugin for Claude advises setting `src_language` together with `enable_lid: false` to force a fixed language, and leaving `enable_lid` enabled for automatic language switching. Its example fixes English:

```javascript
transcript: {
  content_type: 5,  // TEXT
  src_language: 9,  // English
  enable_lid: false
}
```